# TypeScript conventions for a hand-written Plugins API client

These conventions apply to code that calls the Plugins API (Claude Enterprise organizations only) over plain HTTP rather than through an SDK. `getJson` and `handlePage` are the team's own helpers.

```typescript
async function walk(path: string, limit: number): Promise<void> {
  let page: string | null = null;
  do {
    const query: Record<string, string> = { limit: String(limit) };
    if (page !== null) query.page = page;
    const body = await getJson(path, query);
    handlePage(body);
    page = body.next_page;
  } while (page !== null);
}

await walk("/v1/organizations/plugins", 100);
await walk("/v1/organizations/plugin_marketplaces", 1000);
```

**Loop on the cursor alone.** `next_page` is opaque, so the code hands it back as `page` without inspecting, changing or assembling it, and finishes on `null`. Row count plays no role, because List plugins can return a short or empty page with more to come.

**Choose `limit` per resource.** The default is 20 and the minimum is 1. Plugins, installation settings and shares take at most 100, and versions and marketplaces take at most 1,000. Results arrive newest first.

**Send only known query parameters.** An unrecognized one returns `400`, the status also used for invalid input and for operations that do not apply to the plugin or marketplace. Requests without the `ce-plugins-2026-09-01` beta get `400` too if `anthropic-version` is missing or invalid, or if they send a beta that is unrecognized, unavailable to the organization, or in conflict with another.

**Type string fields as `string`.** Component types, `reach`, scan fields, marketplace `source` and error codes may gain values at any time. Avoid closed unions that throw on parse, and give each `switch` a `default` branch that tolerates the unknown value.